A consulting firm's Go service imports Claude spend into a timesheet product. The project column is an empty string on every row, although consultants work inside projects all day. The developer suspects lost data.

In the Usage and Cost Analytics API (reporting by project is in beta, header `analytics-usage-cost-2026-08-24`), the field `claude_project_id` is `null` on every row unless the request groups by it. The developer should add that dimension to the request's group-by values.

The field name and the empty value differ by SDK language:

- **Go:** the field is `ClaudeProjectID`, and it's `""` when empty.
- **C#:** the field is `ClaudeProjectID`.
- **Java:** the field is `claudeProjectId`, and it's `Optional.empty()` when empty.
- **PHP:** the field is `claudeProjectID`.
- **Python:** the empty value is `None`.
- **Ruby:** the empty value is `nil`.